**Q: My Managed Agents worker runs fine on the Claude API with an environment key. Can I reuse that key once we go through a cloud platform?**

No. Environment keys generated in the Claude Console don't work when you use Claude Managed Agents through a cloud platform. There the worker authenticates with that platform's credentials.

On the Claude API, the environment key is what authenticates a self-hosted sandbox worker (beta) to its queue. The Console is the only place to make one, even if the environment was created through the API: open the environment and click **Generate environment key**. Then export it on the worker host along with the environment ID:

```bash
export ANTHROPIC_ENVIRONMENT_KEY="sk-ant-oat01-..."
export ANTHROPIC_ENVIRONMENT_ID="env_..."
```